**Deciding where the agent's work runs**

Two developers at a game studio want an agent that builds and tests level scripts. One would be happy with a sandbox in the cloud. The other wants the work to happen on the studio's existing build servers.

Claude Managed Agents (beta) covers both wishes. An environment is the definition of the sandbox where an agent runs, and an environment with `type: cloud` configures cloud sandboxes for sessions. The first developer would write this in Python:

```python
environment = client.beta.environments.create(
    name="level-scripts",
    config={
        "type": "cloud",
        "networking": {"type": "limited", "allow_package_managers": True},
    },
)
```

The second developer's goal calls for a different option. Running sandboxes on your own infrastructure is done with self-hosted sandboxes instead of a cloud environment, so the studio's choice depends on where it wants the sandboxes to run.